**Q: We hold Cosmos-family tokens, some Cardano and a bit of Dogecoin. I believe the TRES plugin's contacts export gives Dogecoin its own definite network label like the others. Does it?**

It does not. In the `tres-export-3rd-party-contacts` skill of the TRES Finance plugin, addresses that start with `D`, `A`, `L`, `M` or `ltc1` and run 26–35 characters share one label, Litecoin/Dogecoin, explicitly marked as a best guess.

Your other networks are matched by prefix: `cosmos1` is Cosmos, `osmo1` is Osmosis, `terra1` is Terra, and `addr1` or `stake1` is Cardano. The prefix `bnb1` maps to BNB Beacon Chain. Even these come from a best-effort heuristic, which the skill uses because the TRES API does not return a network field.